**Our staff use Claude inside Excel, Google Sheets, and Chrome. Which Compliance API session type do those land in?**

The Excel and Google Sheets add-ins produce local sessions, and so do Claude in Chrome's classic side panel and scheduled shortcuts; other Chrome conversations can be remote sessions or chats. Local sessions run on users' machines while they are signed in with a Claude Enterprise account. They cover Cowork in Claude Desktop, Claude Code (terminal, Claude Desktop, IDE extension), the Claude Science desktop app, Claude for Microsoft 365 (Excel, PowerPoint, Word, Outlook), the Google Docs, Sheets, and Slides add-ins, and those Chrome features. Their `product_surface` is `cowork`, `claude_code`, `claude_science`, `claude_in_chrome`, or a value starting with `office_agents`. Coverage is stable for Cowork, Claude Code, and Microsoft 365, and in beta for the rest.